**Why a redirected marketplace download arrives without your headers**

If a server at another origin receives a redirected request from Claude Code and none of your configured headers are on it, that is expected behavior. Claude Code leaves them all off once a redirect sends the request to a different origin. The rule covers headers set on the marketplace source and headers set on the plugin entry, for both a URL-hosted `marketplace.json` catalog and an `archive` plugin zip.